Server-executed tools in the Claude API, which include `web_search`, `web_fetch`, `code_execution` and `tool_search`, are tools whose code Anthropic runs. They operate in a loop of their own inside Anthropic's infrastructure. One request from an application can set off several web searches or code executions before any response is returned. Within that loop the model searches, reads the results, decides whether another search is needed, and keeps iterating until it has what it needs. The application takes no part in those steps.